Governance is named in the description of one of the 19 partner platforms that receive OpenTelemetry traces of Claude requests. That partner is an agentic control plane in which governance comes built in alongside observability, and its name is Snowflake. A team tracing with the Claude API or the Anthropic SDK can send its traces, the full records of individual requests, there, as it can to other platforms accepting OTLP (OpenTelemetry Protocol).